A data analyst at a mobile game studio has two requests on his desk. One colleague wants in-game actions recorded in OneSignal and read back, and another wants spreadsheet files for a quarterly review. He wonders whether one connector could serve both.

The OneSignal MCP server in the Claude marketplace lists tools for each job. Custom events are handled by a pair, one that creates them and one that gets them:

```
create_custom_events
get_custom_events
```

Two other tools export data as CSV, a comma-separated file format:

```
export_audience_activity_csv
export_subscriptions_csv
```

The first colleague's request maps to `create_custom_events` and `get_custom_events`. For the review, `export_audience_activity_csv` covers audience activity and `export_subscriptions_csv` covers subscriptions. All four tools belong to the same OneSignal connector, which he adds with "Add to Claude."